An agent on Claude Haiku 5.5 might send 30 tools, 18 of them marked `strict: true`. That stays under the cap of 20, since non-strict tools aren't counted. The same request must also hold no more than 24 parameters left out of `required`, summed across strict tool schemas and JSON output schemas, and no more than 16 parameters with union types. Internal limits apply on top. These numbers are the structured outputs complexity limits for Claude 5.5 and earlier models, Claude Mythos Preview included.